**Walking group membership in two passes**

Reconciling group membership against an external system of record takes two passes through the Claude Compliance API. The first collects every RBAC (role-based access control) and SCIM-provisioned group:

```bash
curl --fail-with-body -sS -G \
  "https://api.anthropic.com/v1/compliance/groups" \
  -H "x-api-key: $ANTHROPIC_COMPLIANCE_ACCESS_KEY" \
  -H "anthropic-version: 2026-10-21"
```

The second sends each group ID to `GET /v1/compliance/groups/{group_id}/members`. Paging in either pass uses `limit` and `page`, as on the organization users endpoint. The two calls are named List Compliance Groups and List Compliance Group Members; a single group with a known ID is fetched by Get Compliance Group.